A developer who maintains a gateway in front of several Model Context Protocol (MCP) servers has submitted an idea for splitting long tool lists into folders. She wonders who decides whether her idea gets discussed soon, and whom to ask if the call time keeps clashing with her workday.

Both questions go to the leads of the MCP Progressive Disclosure Working Group, the community group that explores how tools, resources, prompts and tasks could be organized beyond flat lists. Its charter gives the WG Leads autonomous authority over two kinds of decision: meeting logistics and scheduling, and the prioritization of proposals within the group. Autonomous means the leads settle these matters themselves, without a group-wide consensus or Core Maintainer sign-off. She should raise her scheduling conflict and her case for earlier discussion directly with the leads.